**Questions about compaction and preserved thinking on the Claude API**

Models such as Claude Fable 5.1 run a prefix check on replayed `thinking` blocks: the conversation ahead of each block must be unchanged. Compaction, which shortens history, interacts with that check in several ways.

*What happens if my client replaces old turns with a summary and keeps the recent ones?*
That is the `compaction_summary` break, kind `blocks_replaced`. You can drop or strip the thinking in the tail, switch to simple compaction, or adopt on-demand compaction under the `compact-2026-09-04` beta.

*Why does the diagnosis header sometimes name a different pattern for that code?*
The word depends on the amount removed. One code path may show `compaction_summary`, `tail_kept`, or `unknown` with `kind=blocks_replaced`. Rely on the kind, `blocks_removed` or `blocks_replaced`, plus the attribution lines that the `prefix_diff.py` script prints.

*What is simple compaction?*
The request contains a summary and the new turn, with nothing older replayed. It is one alternative to a sliding window, alongside server-side compaction and context editing.

*Can I keep my sliding window?*
You can keep it as it is by giving up the thinking in the turns it retains. A deterministic, recorded strip does this, and so does setting `prefix_mismatch_behavior` to `drop_block`; their effect is equivalent. Measure the outcome.

*May I re-render `system` and `tools` after compacting?*
Yes, on a post-compaction request that sends no thinking blocks. The only other declared boundaries are a new conversation and a user-invoked reset.

*Does switching models count as a boundary?*
It does not. A re-render that carries into later requests on the model that minted the blocks breaks the check, and giving each model its own fixed prompt can break it as well.